Writing a package name into `SKILL.md` doesn't make that package exist where the Agent Skill runs. An author who has listed every library that the Skill needs still has work left before sharing it: confirming that each one is actually available. On the Claude API this is especially relevant, since nothing can be installed at runtime and there is no network access. The checklist for effective Skills combines both duties in a single code-and-scripts item: "Required packages listed in instructions and verified as available."